For standups, code review, architecture decisions, incident response, and technical documentation, the Claude plugin marketplace lists one plugin meant to streamline all five workflows. That plugin is called Engineering, and its page is claude.com/marketplace/plugins/engineering. The description there opens with the words "Streamline engineering workflows" before naming each kind of work.